A tutoring marketplace keeps a local table of which of its Anthropic user profiles are restricted or banned. The developer planned to fill it only from incoming notices, and wonders how to correct a row that may have gone stale.

The relevant feature is organization webhooks, in beta on the Claude API. Its user profile events concern enforcement actions, meaning that Anthropic restricts or bans a profile, or the restriction or ban ends. Delivery of these two events isn't live, so Anthropic doesn't send them, although you can register endpoints for them.

The catch-up method doesn't depend on delivery. First check that the endpoint's `state` is `enabled`, then list your user profiles by enforcement status. Any profile absent from those lists has no open enforcement action, so the marketplace can clear its local flag. Run this regularly, for example daily, and after any endpoint outage.